An agent midway through a task may need a new instruction, a halt, or a decision on a tool call that is held for approval. For an existing Claude Managed Agents session, one `ant` CLI command covers all three and also shows what has happened so far, by loading the transcript and then tracking it live as work continues. That command is `ant beta:sessions connect`, and it requires version 1.32.0 or later of the CLI:

```bash
ant beta:sessions connect sesn_011CZkZAtmR3yMPDzynEDxu7
```